A sign-in connection is what a refresh token belongs to in Sign in with Claude, a beta service. The refresh token is the credential that lets your app get a new ID token without sending the user back to Claude. Control over the connection is shared: your app can end it, and the user can end it as well.